**Q: I run developer tooling at my company and I'm curious about the mechanics. How did Stripe get Claude Code past its security concerns, and how long did it take?**

Scott MacVicar, who leads Stripe's developer infrastructure team, worked directly with Anthropic to produce an enterprise binary version of Claude Code. Anthropic's customer case study on Stripe says the process took two to three months of testing and iteration. What came out of it was a signed binary that bypassed the npm dependency chain, the set of JavaScript packages pulled in through npm, which had been the cause of Stripe's security concerns. With that chain out of the picture, the binary could be deployed safely across the organization, and Stripe went on to roll Claude Code out to 1,370 engineers.